Code that reads thread data in Claude Managed Agents (beta) can't assume each thread's agent has an `id` and `version`. An agent that the coordinator or a dynamic workflow defines reuses the session agent's config minus `id`, `version` and `multiagent`, with its own `name`, `description` and `system`; this is the `inline` form. An advisor consultation shows two fields, `{"type": "advisor", "model": ...}`. Other threads hold a resolved config snapshot with `id`, `name`, `model`, `system`, `tools`, `skills`, `mcp_servers` and `version`. All three shapes appear in the `agent` field of `SessionThread`.